# Questions from Claude Tag admins about setup replies in Slack

**A teammate and I both saw "This workspace isn't set up for Claude Tag yet." Why did only mine have a settings link?**
Claude tailors this reply to the sender. A person who isn't a Slack workspace admin gets no settings link and is directed to ask a Slack workspace admin to run `@Claude connect`.

**What does this mean: "None of the Slack workspaces this channel is shared with is set up for Claude Tag yet. A workspace admin can set one up here."?**
The channel is shared across workspaces in a Slack Enterprise Grid, and not one of those workspaces has been paired with a Claude organization on a Team or Enterprise plan. Running the pairing flow resolves it.

**I'm a Grid Org Admin and `@Claude connect` gave me two codes. Which fixes DMs that never respond?**
Redeem the code beginning with `enterprise_`, which pairs the whole Grid, and leave the `workspace_` code aside. A Grid Org Owner gets the same two codes.

**How do I clear the notice that the legacy Claude in Slack bot is retired effective October 5, 2026?**
At `claude.ai/admin-settings/claude-tag`, open the channel's page and look at **Claude Tag version** on its **Advanced** tab, then do the same on the workspace's page. Set the value to **New**.

**Can the channel stay on Inherit?**
It can if the workspace, or the **Slack** page above the workspace, is set to **New**. Otherwise **Inherit** doesn't work.